To send several Claude prompts for asynchronous processing from TypeScript, wrap each prompt's Messages API parameters in `params`, label it with a `custom_id`, and collect the entries in a `requests` array. The Message Batches API method that accepts this array in `@anthropic-ai/sdk` is `client.messages.batches.create`, and what comes back carries the batch's `id` and `processing_status`.

```typescript
import Anthropic from "@anthropic-ai/sdk";

const client = new Anthropic();

const prompts = ["Explain quantum computing basics", "Explain photosynthesis"];

const messageBatch = await client.messages.batches.create({
  requests: prompts.map((content, i) => ({
    custom_id: `request-${i + 1}`,
    params: {
      model: "claude-opus-5-6",
      max_tokens: 16000,
      messages: [{ role: "user", content }],
    },
  })),
});

console.log(messageBatch.id, messageBatch.processing_status);
```